**Who actually makes the Amadeus Travel Builder plugin for Claude? Is it Anthropic's own?**

It is made by Amadeus, not by Anthropic. Amadeus Travel Builder appears on the Claude marketplace as a plugin filed under two categories, Travel and APIs. Its developer tier is shown as Verified. On the marketplace, that label means the plugin comes from a developer whose identity Anthropic has verified, so Anthropic's stated role here is confirming who the developer is, while Amadeus is credited as the maker. If you are browsing by category, either Travel or APIs is where the Amadeus Travel Builder listing is classified.